# Design note: autocompletion in an MCP client

**Scope.** Our application is a Model Context Protocol (MCP) client built against specification version 2026-07-28. This note covers how it uses completion, the mechanism by which servers suggest values for the arguments of prompts and resource templates.

**Interface.** We will show suggestions in a popup under the input field, where users can filter and select, much as in IDE code completion. MCP is designed to support that experience but does not require it. The protocol mandates no interaction model, so the popup is our own decision and another interface pattern would be equally acceptable.

**References.** Prompt arguments are completed with a `ref/prompt` reference such as `{"type": "ref/prompt", "name": "code_review"}`. Resource template arguments use `ref/resource`, whose `uri` is a URI or URI template, for example `{"type": "ref/resource", "uri": "file:///{path}"}`.

**Flow.** Typing in an argument triggers a `completion/complete` request, and the server's suggestions fill the popup. Further typing triggers another `completion/complete`, and the refined suggestions replace the first set.

**Client behavior.** Three SHOULD-level recommendations apply to clients, and we follow each:

1. Debounce rapid completion requests, so that a burst of keystrokes does not become a burst of requests.
2. Cache completion results where appropriate.
3. Handle missing or partial results gracefully. The `total` and `hasMore` fields of a result are optional, so the popup has to render correctly without them.